**I added `Read(./.env)` to the deny list in our Claude Code managed settings, so nothing in a session can open that file now, right?**

That assumption goes too far. With `Read` deny rules alone, programs such as scripts and MCP servers can still open the denied files. A rule like `Read(./.env)` or `Read(./secrets/**)` in the `permissions.deny` list of your organization's policy therefore leaves those routes to the file open.

For the MCP side, an administrator can set a managed MCP allowlist, which limits which MCP servers developers can run in Claude Code.